**Archiving a credential vault in Claude Managed Agents with Ruby**

A Ruby application that created a vault to store MCP server credentials may later want to archive it. The operation needs the identifier returned at creation, which looks like `"vlt_01ABC..."`. That ID is handed to the `archive` method of the beta vaults resource, written in full as `client.beta.vaults.archive`.

```ruby
vault = client.beta.vaults.create(
  display_name: "Alice",
  metadata: {external_user_id: "usr_abc123"}
)

client.beta.vaults.archive(vault.id)
```